Claude Enterprise organizations do not share content with one another. An organization is the boundary around members, groups, settings, and data, so projects, conversations, artifacts, and custom skills created in one cannot be reached from another. Organization settings are equally separate: what is configured in one has no effect in the next. The exception is a linked parent/child organization structure, which very large deployments can run and which softens parts of this separation.